Five items are recorded on the case report form for a non-serious adverse event, local and systemic reactions included: a description, onset time, the clinician's severity assessment, relationship to study product, and the time it resolved or stabilized. Judging relationship is reserved for people trained and authorized to make a diagnosis, and every event during the study is documented whatever its relationship, then followed to adequate resolution. This is example wording, meant to be customized, from 8.3.4 of FDA-Clinical-Protocol-Template.md in the anthropics/healthcare clinical-trial-protocol skill from Anthropic.